Every Monday an operations analyst at a freight company pastes thousands of spreadsheet rows into a prompt as raw text. What she really wants is for the file itself to be present in the container, as a file.

The Claude beta Messages API (POST `/v1/messages`) has a content block for this, `container_upload`, which represents a file to be uploaded to the container. She adds the block to a message's `content` array. It needs `type: "container_upload"` and a `file_id` string that identifies the file, and it optionally accepts `cache_control`.

```json
{
  "type": "container_upload",
  "file_id": "<file id>"
}
```

Files uploaded through this block are available in the container's input directory, so that is where her weekly shipment file will be. The block carries the identifier and has no field for the rows themselves.